Priyanka joined a logistics company as a product manager three weeks ago. People keep telling her that the warehouse scanner redesign "was talked about a lot last quarter," but nobody remembers where. Her workspace has many Slack channels and she doesn't know which ones to open.

The partner-built Slack plugin in Anthropic's knowledge-work-plugins GitHub repository has a command for this job, `find-discussions`, defined in `partner-built/slack/commands/find-discussions.md`. Its description reads: "Find discussions about a specific topic across Slack channels". Because it works across channels, Priyanka doesn't have to guess where the conversation happened.

She supplies only the subject. The command takes its topic from `$ARGUMENTS`, the placeholder for the text given with the command, and its instructions open with "Given the topic provided in $ARGUMENTS:". For Priyanka, that topic is the warehouse scanner redesign.